On her second day at a game studio, a newly hired data engineer has access to the company's ClickHouse Cloud account but no map of it. She needs to learn what exists and how the tables are laid out before she writes any SQL. The ClickHouse connector for Claude lets her browse ClickHouse Cloud organizations, services, databases and table schemas, a schema being the structure of a table. She can ask in conversation, starting broad and narrowing down. For organizations, the connector includes `get_organizations` and `get_organization_details`. For services, it includes `get_services_list` and `get_service_details`. For the data itself, it includes `list_databases` and `list_tables`. A natural order is to ask Claude which organizations and services there are, then which databases, then which tables.